Halfway through a troubleshooting call, Emeka got nervous. A colleague had asked him to start Claude Code from an empty folder with the command below, and it greeted him with the setup screens he'd last seen on installation day. He feared his configuration had been erased.

```bash
CLAUDE_CONFIG_DIR=~/claude-clean/config claude --setting-sources user
```

Those screens are the expected result. The `CLAUDE_CONFIG_DIR` environment variable makes Claude Code use the fresh directory in place of `~/.claude`, and the first launch against it goes through first-run setup again. Seeing setup is his confirmation that the clean configuration directory is in effect.

Emeka completes the screens and repeats the action that caused the problem. Two things carry into the session regardless: managed settings, and connectors if he logs in with a claude.ai account.